**Choosing one recipient or everyone on the Zoom Video SDK command channel**

Whether a custom command reaches a single participant or the whole session depends on one argument, as the partner-built Zoom plugin's Windows Video SDK example describes it. A specific user object targets that person, while NULL broadcasts to all participants. The caller gets back a `ZoomVideoSDKErrors` value reporting the result. The method that works this way is `sendCommand(user, cmd)` on the `IZoomVideoSDKCmdChannel` interface, shown here broadcasting:

```cpp
ZoomVideoSDKErrors err = m_cmdChannel->sendCommand(nullptr, command.c_str());
```